**Anthropic has a guide called "Secure your Managed Agents deployment". Going through it by hand against our agent's settings is slow. Can that comparison be automated?**

Claude Code can do it. Its bundled `claude-api` skill, an Agent Skill for building on the Claude API and Claude Managed Agents (beta), has a `managed-agents-secure` subcommand that compares one agent's settings with that guide. Put your agent's ID after the subcommand, replacing the placeholder:

```text
/claude-api managed-agents-secure <agent-id>
```

Leave the ID off and the skill prompts you for it. Update first if your install is old, since the subcommand needs a current Claude Code and `claude update` upgrades it. The skill reads the agent through the `ant` CLI, so configure that for the agent's workspace beforehand.